# How to change a teammate's permission mode in Claude Code

In Claude Code agent teams, which are experimental and need `CLAUDE_CODE_EXPERIMENTAL_AGENT_TEAMS=1`, a spawn request can't assign a permission mode to an individual teammate. Each new teammate begins in the mode of the lead session. That includes `bypassPermissions`, the mode that `--dangerously-skip-permissions` turns on. The exception is a lead in `dontAsk` mode, whose teammates start in Manual mode (for a split-pane teammate, on v2.1.317 or later). Any adjustment comes after the teammate is running.

**Split-pane teammate**

1. Switch to the teammate's pane.
2. Press `Shift+Tab` to cycle its mode.

**In-process teammate**

1. Select the teammate in the agent panel with the arrow keys and press Enter to view its session.
2. Press `Shift+Tab`. The teammate checks its mode at the start of its next turn.
3. Check the lead's mode, because it can take precedence. While the lead is in `acceptEdits`, `auto`, or `bypassPermissions` mode, an in-process teammate that isn't in plan mode runs in that same mode. Setting the teammate to Manual has no effect on this, even when its status bar reads Manual.

**Making an in-process teammate ask before editing**

1. Press Enter on the `main` row in the agent panel.
2. Switch the lead to Manual mode as well.

The change reaches beyond one teammate: the lead now asks too, and so does every other teammate that is in Manual mode.

**Answering the prompts**

Respond to each permission prompt wherever it appears, either in the lead session or in the pane belonging to a split-pane teammate.